**Q: Honestly, I've been picking APIs by hand for years and it works, even if it's tedious. What problem does Jentic say it's solving?**

Jentic's listing in the Claude marketplace aims at exactly that tedium. It says that finding the right API "usually means a dozen tabs, a few directories, and an afternoon reading docs," and it claims that "Jentic turns that into one question." Both statements are the listing's own description of the problem and of the product. The single question it has in mind is asked inside Claude: the user says in plain language what they are building, and Jentic searches more than 10,000 APIs and returns the ones that fit, with their endpoints, auth, and rate limits.